# Support ticket: a required tag is missing from a Claude project

**Question.** Our organization requires the `cost-center` tag key on newly created projects. In claude.ai I can change a project's value for it, but I can't remove it. One private project now has no value at all. How is that possible, and can I find out what happened?

**Reply.** An Admin API key can do this. The project tag endpoints of the Claude Admin API (beta, header `ce-project-tags-2026-10-09`) don't hold a key with the project tag scopes to the limits that people have in claude.ai.

*Removal is allowed.* Such a key can remove the value of a required tag key. The script may not have known the key was required, because the API doesn't report that. The requirement is an owner's setting on the tags page (https://claude.ai/admin-settings/tags), alongside the settings that allow a tag key on chats and sessions or require it on new ones.

*Private projects are in reach.* In claude.ai, setting tags takes edit access to the project. The key reads and sets tags across the organization, private projects included, apart from projects that return a `404` error. A key with only `write:project_tags` also sees a project's full set of tags, which is returned by every request that sets or removes them.

*Where to look.* Each request that changes something adds one activity to the Compliance API Activity Feed. Search for `type` `claude_project_tags_updated`, which covers setting and removing tags. The other type, `claude_project_tag_key_values_updated`, records a value added to a key's list and isn't relevant here.

*If you find nothing,* an API removal is still possible. A request that returned a `503` error but did make its change might have no activity in the feed.